**The response check for a new `wag` credential**

The response check is the last developer step in giving an agent access through workload authorization grants (beta) in self-hosted Claude Managed Agents. Compare the returned `wag` vault credential with your request: any scope or tenant you sent has to be there and not `null`. On a mismatch, delete the credential and create it again with the cURL request to `/v1/vaults/<vault_id>/credentials` or with `ant` and its `--auth` flag:

```bash
ant beta:vaults:credentials create \
  --vault-id vlt_011CZkZDLs7fYzm3hXhGLUvx \
  --display-name Tickets \
  --beta managed-agents-2026-04-01,self-hosted-2026-12-01 \
  --auth '{type: wag, mcp_server_url: "https://mcp.example.com/tickets", scope: "tickets:read"}'
```